A dental clinic's appointment chatbot is halfway through an upgrade. One service uses a freshly upgraded Anthropic SDK, while an old health-check script still calls Claude with `curl` and an `x-api-key` header. The developer wonders whether the script has to change how it passes the key.

It doesn't have to, because the Claude API accepts a key in either header. What changed is the client side: the Anthropic SDKs and the `ant` CLI releases for API version `2026-10-21` put the key in `Authorization: Bearer <key>`, where earlier releases used `X-Api-Key`. To move the script to the new version, set `anthropic-version`:

```bash
curl https://api.anthropic.com/v1/messages \
  -H "x-api-key: $ANTHROPIC_API_KEY" \
  -H "anthropic-version: 2026-10-21" \
  -H "content-type: application/json" \
  -d '{
    "model": "claude-opus-5-6",
    "max_tokens": 1024,
    "messages": [{"role": "user", "content": "Hello, Claude"}]
  }'
```

A proxy or gateway that reads or sets `X-Api-Key` for the upgraded service does need attention.